Disabling by the API is what happens to a Claude OpenTelemetry destination (an OTLP endpoint that receives spans) in two cases: every delivery fails for 24 hours, or the endpoint sends a `3xx` redirect. From then on the Claude API drops the spans meant for that destination. Enabling the destination again restarts export, but the dropped spans are never sent.